A developer building an inventory system for a family shop has already explored ideas with Claude Code at length. She suspects some points are still ambiguous, but she can't pick them out herself.

The "interviews" pattern in "A field guide to Claude Fable 5" covers this stage. The author notes that unknowns likely remain even after sufficient brainstorming, and so asks Claude to interview them about any unknowns or ambiguities. The author advises giving Claude context about the problem along with the request, so that the context guides its questions.

The example prompt is: "Interview me one question at a time about anything ambiguous, prioritize questions where my answer would change the architecture." The developer would describe the shop's inventory problem first, send that prompt, and answer each question as it comes.